PROVEN was the verdict of an independent verification on a product page rewritten from PHP 5 into Python and FastAPI, after 14 new inputs matched the real PHP. Before that, the slice had 17,957 passing tests and 17,727 identical comparison cases, and two high-severity review findings had been fixed: a page request that held a database write lock, and expired specials that were still displayed. The codebase was osCommerce, roughly 44,000 lines of PHP, for which the code-modernization plugin for Claude Code had extracted 97 rules (26 critical) and written a six-phase plan.